**Q: Canva Pro account. Which API call duplicates a template? Using Anthropic's canva-creator skill.**

There isn't one. The Canva Connect API reference in the canva-creator skill, from Anthropic's small-business plugin, says Pro and Teams users have no direct "copy template" endpoint. The skill follows a three-step workflow for them instead.

First, it lists designs by name:

```
GET /designs?ownership=any&query={template name}
```

Second, it shows the user the top 3 matches and gets confirmation. Third, it calls `POST /designs` with `asset_type` to create a blank design of the right dimensions, then describes what the user needs to update manually in Canva. The result is an empty design at the correct size rather than a duplicate, so part of the work is finished by hand.